The "Never cut" list in the IB/M&A reference of S&P Global's tear-sheet skill, found in the GitHub repository anthropics/financial-services, protects four parts of the tear sheet from removal for page length. They are the Business Overview, the Revenue & Segment Breakdown, the core of the Financial Summary, and the company's own transactions within M&A Activity. The reference numbers these parts 2, 3, 4 core and 6a.